At a furniture manufacturer, the platform engineer wants a small Rust utility for administering the company's Claude setup. She starts from the crate that already drafts product descriptions, reusing both its dependency line and its client-building function.

Administrative calls go through the Admin API, and Anthropic's Rust SDK (in beta) needs an extra Cargo feature for it, added on top of the normal install:

```bash
cargo add anthropic --features admin
```

The reused client deserves a second look. When an API key isn't scoped to one workspace, a common setup names the workspace in a default header:

```rust
let client = anthropic::ClientBuilder::from_env()
    .default_header("anthropic-workspace-id", id)
    .build()?;
```

The Admin API refuses the `anthropic-workspace-id` header. A client built that way is therefore unsuitable for her utility, which needs a client constructed without that default.